**Q: Which month does month-end-prep close if I don't name one?**

The prior calendar month. Step 1 of the month-end-prep skill in Anthropic's small-business plugin is about agreeing on the target month, and it has three parts. Claude is told to ask you which month to close, to default to the prior calendar month if you don't specify, and to confirm the choice before pulling any data. If you start in June and give no month, the default is May, and the skill calls for confirming May with you before anything is fetched from your ledger or payment processors.